An in-scope technical design question in the Model Context Protocol's Progressive Disclosure Working Group is not left to the WG Leads alone. The working group has to agree on it, so the decision is made by WG consensus. If the design turns into a change to the MCP specification, consensus is only the first step, since Core Maintainer approval must follow.